Claude 3.5 Haiku received a price cut on December 3, 2024, when Anthropic lowered it to $0.80 per million input tokens and $4 per million output tokens. The new price held across all platforms: the Anthropic API, Amazon Bedrock and Google Cloud's Vertex AI. Anthropic said the aim was to make the model more accessible for a wide range of use cases. The faster, latency-optimized version running on AWS Trainium2 had its own price of $1 per million input tokens and $5 per million output tokens.